**Which way should you set `ANTHROPIC_API_KEY` for Claude Code?**

Claude Code deliberately ranks an API key in the `ANTHROPIC_API_KEY` environment variable above an authenticated subscription, so that you have flexibility in how you authenticate. You have three options.

**You want your Claude subscription's included usage.** Do not set the variable. Keeping it unset avoids unexpected API charges.

**You need a specific key occasionally.** Set it for the current terminal session only. While it is set, usage is billed to that key at API rates instead of the subscription.

| Shell | Command |
|---|---|
| macOS/Linux | `export ANTHROPIC_API_KEY='your-api-key-here'` |
| Windows CMD | `set ANTHROPIC_API_KEY=your-api-key-here` |
| Windows PowerShell | `$env:ANTHROPIC_API_KEY="your-api-key-here"` |

**You want the key to stay in place.** Set it permanently. On macOS or Linux with zsh, the default shell on macOS, append the export line to the shell config file and apply it:

```
echo 'export ANTHROPIC_API_KEY="your-api-key-here"' >> ~/.zshrc
source ~/.zshrc
```

Users of bash write to a different file:

```
echo 'export ANTHROPIC_API_KEY="your-api-key-here"' >> ~/.bash_profile
source ~/.bash_profile
```

On Windows, go to System Properties → Advanced → Environment Variables and click "New" under "User variables". Enter `ANTHROPIC_API_KEY` as the variable name and your key as the value, click OK, and restart the terminal. A permanent key keeps taking priority over a subscription login until you remove it, so this option does not suit someone who relies on a subscription.